**Ending a Claude cookbook with "We've demonstrated how the SDK enables..." is fine, right? It sums things up.**

No, that exact opening is the example of what to avoid in the cookbook-audit skill, the notebook review rubric in Anthropic's claude-cookbooks repository. The skill treats "We've demonstrated how the SDK enables..." as a generic summary. What it asks for instead is actionable guidance, and its model phrasing is "Consider applying this to X... Next, try Y...". The first version looks back at the SDK and what the notebook showed. The second points the reader toward a place to apply the technique and a specific thing to try next.